"Spend a round only on a change the eval can see" is a rule for hill-climbing a Claude-powered app, where each round applies a change and re-runs a fixed eval. The test is the noise floor, the amount the score moves by chance. With an effect below that floor, the keep-or-revert decision is largely random. One exception applies: a fix the user requested by name gets its round regardless, and the round's status message says so if the result is expected to land inside the noise floor.